To load-test a parcel-locker support agent, an engineer clones the production database and configuration into a second cluster. The cloned configuration still names the production bucket that holds uploaded locker photos.

That leftover setting puts the photos at risk. In self-hosted Claude Managed Agents, the Files API (in preview) keeps each file's contents in a file store, which is a bucket or, for servers on one host, a directory. A server that runs on a copy of the database can delete the files in that store. Staging is the usual example, and a load-test cluster built from a clone is the same case.

Access to a store should go to one deployment only. Before the test cluster starts, the engineer makes sure that it has no access to the production bucket, and gives it a store of its own if the test needs file uploads.